One authorization server at a survey-builder company accepts signed agent tokens from several identity providers. Its lookup lowercases the `iss` value and trims slashes before searching for a customer, and the developer wonders whether `iss` alone tells customers apart.

For workload authorization grants from Claude Managed Agents (beta, by request), which are JWTs that identify an agent and its organization, `iss` must exactly match a customer issuer URL that the server has stored. The loose comparison should be replaced with an exact one.

Claude Managed Agents gives each customer a unique issuer URL. Some other issuers serve many customers from one URL and distinguish them by the `tenant` claim. For that reason, the developer should consider also requiring `tenant` to match the customer that the issuer lookup found.